An expired Files API file can no longer serve as input to the Claude Messages API: a message that references it fails. In the Anthropic PHP SDK, the reference is the `fileID` in a `document` block's source, and the expiry comes from `expiresInSeconds` at upload. Because that expiry can't be changed later, pick a duration that covers every message that will cite the file.

```php
['type' => 'document', 'source' => ['type' => 'file', 'fileID' => $file->id]]
```